An online bookstore has a review screen where a manager ticks which catalog edits an agent may make. Three edits are waiting, and the developer wants one Submit button to approve some and refuse others.

Claude Managed Agents (beta) takes these answers as `user.tool_confirmation` events. Each tool call whose `evaluated_permission` (the outcome of its permission check) is `"ask"` needs one. The event puts the ID of the tool-use event in `tool_use_id`, sets `result` to `"allow"` or `"deny"`, and uses `deny_message` to explain a refusal. A single `events` request can carry several confirmations, which suits the Submit button. In Python:

```python
client.beta.sessions.events.send(
    "sesn_011CZkZAtmR3yMPDzynEDxu7",
    events=[
        {
            "type": "user.tool_confirmation",
            "tool_use_id": "sevt_011CZkZbMpR8aS3Wtv5Yq2Ln",
            "result": "allow",
        },
        {
            "type": "user.tool_confirmation",
            "tool_use_id": "sevt_011CZkZcNqT9bT4Xuw6Zr3Mo",
            "result": "deny",
            "deny_message": "Leave prices unchanged during the sale.",
        },
    ],
)
```